Five kinds of need call for an interface inside the conversation instead of a text reply: digging into complex data, setting many configuration options, looking at rich media such as a PDF or 3D model, watching a system in real time, and working through a multi-step process. A Model Context Protocol (MCP) server covers these cases by returning interactive HTML that a supporting host displays in the chat. The MCP extension that makes this possible is called MCP Apps.